"Connect Claude to your legal ecosystem" is a heading on Anthropic's Claude for legal teams page (claude.com/solutions/legal). Beneath it, Anthropic says that plugins for three categories of tool can be browsed in one place: legal research, document management, and contract tools. Legal plugins are combinations of tools, skills, and integrations that tune Claude to an industry.